**Q: What does Claude show for someone who isn't in our Common Room workspace?**

If the person turns up in Prospector, Common Room's data on people and companies outside your workspace, the contact-research skill of the Common Room plugin has Claude use a short format in place of the full profile:

```
## [Name] — Prospector (not in your workspace)

**Person:** [role, company — only fields returned]
**Company:** [employees, sub-industry, technologies, location — only fields returned]

**Next step:** "Want me to save [Name] as a contact in Common Room?"
```

The person line carries role and company. The company line carries employees, sub-industry, technologies and location. Both are limited to fields that Prospector actually returned, and the output ends with the offer to save the person as a contact.